**Changing models under a working browser request**

A browsing request that succeeds on `claude-sonnet-5` or `claude-opus-4-8` can be refused after a fallback swaps in a model without browser support, even though the tools and messages are unchanged. The refusal comes from the Claude API as `invalid_request_error`, ahead of any work by Claude. Check that each model your application might select supports the browser use tool's `browser_toolset_20260801` entry before sending it.